**Planning exercise: price and platform for a browser-testing agent on Claude Opus 5.5**

A team runs a long-lived agent on Claude Opus 5 that operates a test environment through computer use. They are weighing Claude Opus 5.5 (`claude-opus-5-5`), which Anthropic launched on September 22, 2026 for long-running agentic coding and knowledge work.

*Step 1: compare rates.* Claude Opus 5.5 launched at $4 / $20 USD per MTok (million tokens, input then output), against $5 / $25 USD for Claude Opus 5. For 10 million input tokens and 2 million output tokens, those rates give $40 + $40 = $80 on Claude Opus 5.5 and $50 + $50 = $100 on Claude Opus 5, assuming equal token counts.

*Step 2: check the limits.* The model has a 1M token context window, 128k max output tokens and adaptive thinking that is always on.

*Step 3: list the platforms.* At launch, five offered the model: the Claude API, Claude in Amazon Bedrock, Claude Platform on AWS, Claude Models on Google Cloud (Google managed), and Claude in Microsoft Foundry. Fast mode, a research preview, became available for Claude Opus 5.5 on the Claude API that day.

*Step 4: match the computer use tool to the platform.* The team's code declares `computer_20251124`. At launch the outcome depended on where the request went:

| Platform | `computer_20251124` on Claude Opus 5.5 |
|---|---|
| Claude API | 400 error; `computer_toolset_20260801` required |
| Claude Models on Google Cloud (Google managed) | 400 error; `computer_toolset_20260801` required |
| Amazon Bedrock | kept working |

If the team wants to try fast mode on the Claude API, their plan must include the move to `computer_toolset_20260801`. On Amazon Bedrock the existing tool declaration can stay.